Claude Code 2.1.299 stopped following HTTP redirects on several MCP-related routes. Requests to claude.ai's connector proxy and to Anthropic-hosted MCP servers no longer follow them, although redirects by a connector's own server are unaffected. In cloud sessions and self-hosted runner sessions, MCP requests no longer follow HTTP redirects that come from the session's MCP proxy.